# Design note: capacity and budget for a move from Claude Fable 5 to Claude Fable 5.2

**Scope.** This note covers a Messages API service that calls `claude-fable-5` today and will call `claude-fable-5-2`. In Python, the model change itself is one line:

```python
model = "claude-fable-5"  # Before
model = "claude-fable-5-2"  # After
```

**Rate limits.** Claude Fable 5.1 and Claude Fable 5 draw on one shared rate limit. Claude Fable 5.2 isn't part of that pool and has a limit of its own. The headroom you measured on Claude Fable 5 therefore describes a different limit, so look up the Claude Fable 5.2 limit before any production traffic moves.

**Priority Tier.** Claude Fable 5 is supported on Priority Tier, and Claude Fable 5.2 is not. An organization holding a Priority Tier commitment has to plan capacity for the migrated traffic separately.

**Unit prices.** All figures are USD per million tokens.

| Token type | Claude Fable 5 | Claude Fable 5.2 |
|---|---|---|
| Input | $10 | $8 |
| Output | $50 | $40 |
| Prompt cache read | $1 | $0.20 |

**Measurement plan.** Unit prices don't settle the total bill, so three tasks follow the switch:

1. Repeat the effort sweep on your own evals. The effort parameter controls how deeply Claude Fable 5.2 thinks, and a sweep compares results across effort levels.
2. Record new baselines for cost and for latency.
3. Review the system prompts, skills and other instructions being carried over, looking for material designed for earlier models.